# Decision guide: what a C# client does with each Managed Agents tool call

In Claude Managed Agents (beta, under `client.Beta` in the C# SDK), a tool call shows up as an event on the session stream. Two things decide the client's response: the event type in `e.Value`, and the evaluated permission, read as a string with `e.EvaluatedPermission?.Raw()` while iterating `stream.Enumerate()`.

| Event | Permission | Client action |
|---|---|---|
| `BetaManagedAgentsAgentToolUseEvent` | "ask" | Decide, then send a confirmation |
| `BetaManagedAgentsAgentMcpToolUseEvent` | "ask" | Decide, then send a confirmation |
| `BetaManagedAgentsAgentCustomToolUseEvent` | "allow" | Run the tool now |
| same | "ask" | Decide, confirm, and run later if allowed |
| same | "deny" | Nothing; the server answers a denied call |
| same | any other value | Throw `InvalidOperationException`; do not run |

A custom tool is one that your own code executes. Custom calls that already have a result are skipped regardless of permission.

The confirmation is an event sent to the session:

```csharp
new BetaManagedAgentsUserToolConfirmationEventParams { ToolUseID = call.ID, Result = allowed ? "allow" : "deny" }
```

The value of `allowed` comes from a function you write, here called `Approve`. It receives the tool's name and its input, an `IReadOnlyDictionary<string, JsonElement>`, and either asks a person or applies a rule of your own. MCP events also carry `McpServerName`, so the name can be qualified:

```csharp
bool allowed = Approve($"{call.McpServerName}/{call.Name}", call.Input);
```

Two limits apply to `Approve`. If nobody is watching the run, it should deny. It must never wave through every paused call.

"Run later" in the table has a precise meaning: wait until the server echoes your confirmation as a `BetaManagedAgentsUserToolConfirmationEvent` whose `ProcessedAt` is not null and whose `Result` is "allow". Until it is processed, a queued confirmation can still be dropped.